Naming a new Zoom Doc, supplying its text and choosing where it goes each map to one parameter in the Zoom plugin's zoom-mcp skill. The name travels in `file_name`, and the body travels in `content`, shown as Markdown. Placement under a specific folder or parent object is optional and uses `parent_id`. All three belong to the Zoom Docs MCP tool `create_file_with_content`, called here without the optional one:

```text
create_file_with_content
  file_name: "Q1 Planning — Action Items"
  content: "# Action Items\n\n- Owner: ..."
```